**Is `option.WithRequestTimeout()` just another spelling of a context deadline?**

*I see several timeout knobs in the Anthropic Go SDK and figured they were interchangeable.*

They aren't. There are three controls, and each measures something different:

- **A context with a timeout** bounds the whole call, with every retry counted inside it.
- **`option.WithRequestTimeout()`** bounds a single attempt, so each retry gets its own allowance.
- **`option.WithStreamIdleTimeout()`** concerns silence, not total duration. It sets how long a stream that has already started may go without receiving data before it fails. The default is 5 minutes, and `0` removes the limit. Pass it to the client or to one request.

Pick by the question you're answering: how long overall, how long per try, or how long a quiet stream is tolerated.